Marta runs IT for a logistics company and has just connected a new login system so the warehouse-software team can sign in from Claude Code. The first developer to try gets an error from the identity provider (IdP) about an unknown or unsupported scope.

The team signs in through Claude apps gateway, which uses OpenID Connect (OIDC) and sends the IdP a list of scopes, the named permissions a sign-in asks for. By default that list is `openid profile email offline_access`. Marta's IdP rejects scopes it doesn't recognize.

The fix is to set `oidc.scopes` in `gateway.yaml` to exactly the list her IdP accepts. Whatever else she removes, the list must include `openid`. If she leaves out `offline_access`, sessions no longer renew silently, so she should keep that scope whenever the IdP supports it.